A release manager at a tutoring company oversees three developers who work on an iOS app with built-in Zoom lessons. He is writing the team's dependency rules and must decide how tightly to fix the version of Zoom's library.

The Zoom plugin, a partner-built Claude plugin in Anthropic's knowledge-work-plugins repository, addresses this in the iOS versioning and compatibility reference of its Meeting SDK skill. Its practice is "Pin exact SDK package release." Pinning means naming one full release of the Zoom iOS Meeting SDK, in the form of the version the reference observed, `v6.7.5.33005`, instead of accepting whichever release is newest.

With a pinned release, an upgrade is a deliberate step. That matters because the reference attaches checks to upgrades: re-verifying category and protocol method availability and re-testing background and audio interruption flows.